Grace is chief of staff at a nonprofit, and she is deciding whether it is worth linking the HR system to Claude. She wants concrete moments in a working week when it would be used.

The BambooHR listing in the Claude marketplace names four. It describes the connection as useful for answering people questions in the middle of another task, pulling headcount or turnover numbers before a meeting, clearing a backlog of time off requests, or checking a candidate's status without opening the ATS, the applicant tracking system. Grace can map each to her own week. She could ask a staffing question while drafting a memo, get turnover numbers ahead of a board meeting, work through leave requests that piled up while she traveled, and find out where a finalist stands, all by asking Claude once BambooHR is connected.